**Q: On a Mac, setting up clangd-lsp for Claude Code. It's just `brew install clangd` and done, right?**

Not according to the plugin's README. For macOS, the clangd-lsp README names the Homebrew package `llvm`, and it adds a second step, which is putting that package's `bin` directory on your PATH:

```bash
brew install llvm
export PATH="/opt/homebrew/opt/llvm/bin:$PATH"
```

The first line installs LLVM through Homebrew. The second places `/opt/homebrew/opt/llvm/bin` at the front of PATH. Both come from the README of clangd-lsp, the plugin in Anthropic's anthropics/claude-plugins-official repository that supplies clangd, the C/C++ language server, to Claude Code for code intelligence, diagnostics and formatting.